For data that can't leave your network, the self-hosted sandbox of Claude Managed Agents (beta) keeps the sandbox's files and processes on your worker, the program running tool calls on your machines. A cloud environment differs, because its sandbox files and state reach Anthropic. One limit remains: whatever a tool returns to the model still goes to the Managed Agents service.